`slack_channel_set_up_environment_not_found` is returned with status `404` by a Slack channel setup request in the Claude Tag API (beta, Claude Enterprise organizations only). The message reads:

```text
settings.environment_id: names no environment the organization can use
```

The API didn't find the environment named in the settings. Setup of the channel itself succeeded, so the channel stays set up with nothing stored. Correct the environment setting, then change the channel's settings or send the setup request again.